On Monday morning, a sales manager at a software reseller finds that last week brought far fewer enquiries than the week before, and each one cost more. The managing director wants a reason by noon.

The skill built for this is `ads-drop-diagnosis`, included in Google Ads and Meta Ads Skills by PaidSync.ai, a Claude marketplace plugin. According to the listing, it explains why ad results dropped or why cost per result rose. It accepts two kinds of export from Google Ads, Microsoft, Meta or LinkedIn: day-by-day exports, or two-period exports that cover two spans of time. For the sales manager, either a daily file or a last-week-versus-previous-week file fits that description. The listing names "why did results drop" and "CPA went up" as prompts to use it for, and his situation matches both.